"Try it on something!" was the closing line of a backend lead's draft note about the team's new AI coding agent. He suspects most readers will nod, close the message and never open the tool, because nothing in it tells them where to begin.

The Claude Code communications kit treats this as a pre-send item for any Claude Code launch: choose one concrete first task, a real bug or file in the company's own codebase. Generic examples don't convert, while a specific one such as "fix the flaky test in `auth_test.go`" does. He looks through his repository for a test that everyone knows fails intermittently and writes its actual filename into the announcement's suggested prompt, "The test in [file] is flaky — figure out why and fix it." Readers then have a single recognizable job to hand Claude Code right after starting it.